**Worked example: revising a prompt one change at a time**

This hypothetical session applies the advice in Anthropic's "Best practices for prompt engineering for 2026" (November 10, 2025), which says to begin with a simple prompt, add complexity only when needed and test each addition for real improvement. The guide expects revision, since a first prompt rarely works perfectly, and it warns that extra length and complexity do not always help.

**Attempt 1.** A developer pastes in a function and asks, "Can you suggest changes?" Suppose the reply is a list of suggestions, while the developer wanted edited code. Anthropic's fix is to be explicit about the action, so the request becomes "Change this function."

**Attempt 2.** Suppose the edit now misses the point. For off-topic responses the guide prescribes spelling out the actual goal and supplying context about the reason for asking. The developer adds one sentence explaining that the function must be easier for new teammates to read.

**Attempt 3.** Suppose the result is relevant but generic. The remedies are more specificity, examples, or an explicit request for comprehensive output. The developer adds the guide's phrase "go beyond the basics."

**Evaluation.** After each change, the developer runs Anthropic's four quick checks:

- Does the output match the specific requirements?
- Did the result take one attempt or multiple iterations?
- Is the format consistent across multiple attempts?
- Does the prompt avoid the common mistakes, such as over-engineering?

These checks are informal. Objective measurement of prompt effectiveness is covered in Anthropic's prompt engineering course at anthropic.skilljar.com.